`access_denied` is the error an app receives in Linked billing (beta, Claude API) when a person with no linkable organization returns from the approval page. This is one cause of the error: the person holds neither the Admin nor the Billing role in any Claude organization that is eligible to link, which leaves the page with no organization to offer.